**Prompts between 512 and 1,023 tokens**

A prompt in the range from 512 to 1,023 tokens falls short of what Claude Sonnet 5 can cache, yet it is long enough on Claude Opus 5.6. Nothing in the application's code has to be rewritten to benefit. Teams leaving Claude Opus 4.8, 4.7, 4.6, 4.5 or 4.1 see the bar come down as well. The value behind this is the minimum cacheable prompt, which is 512 tokens on Claude Opus 5.6 and 1,024 on Claude Sonnet 5.